**How do I find out which level a Slack channel's guest policy is coming from in Terraform?**

Read `items.sources.guest_policy` in the `anthropic_beta_claude_tag_slack_channels` data source of the Anthropic Terraform provider, which is in public beta. That data source lists the channels of one Slack workspace, and `sources.guest_policy` reports the settings level behind each channel's `guest_policy` value. It has six read-only members: `default`, `slack_channel`, `slack_default`, `slack_grid_channel`, `slack_parent_channel` and `slack_workspace`. Setting `include_inherited` to `true` makes `settings` hold what applies in each channel once the levels above it are taken into account.

```hcl
data "anthropic_beta_claude_tag_slack_channels" "all" {
  slack_workspace_id = "T0123ABCD"
  include_inherited  = true
}

output "guest_policy_source" {
  value = data.anthropic_beta_claude_tag_slack_channels.all.items[0].sources.guest_policy
}
```